**PHP here, with a colleague on Go. What are the credential fields called in our Claude SDKs? We're creating environment variable credentials for a self-hosted Claude Managed Agents server.**

An environment variable credential, which gives a sandbox a placeholder that the egress gateway replaces with the secret, has three fields that your server checks. Their spelling depends on the SDK language:

| Field | Java, PHP | C#, Go |
|---|---|---|
| `networking` | `networking` | `Networking` |
| `allowed_hosts` | `allowedHosts` | `AllowedHosts` |
| `injection_location` | `injectionLocation` | `InjectionLocation` |

You would write `allowedHosts` and `injectionLocation` in PHP, and your colleague writes `Networking`, `AllowedHosts`, and `InjectionLocation` in Go. The server's rules don't change with the language: networking must be of type `limited`, each host must be in `egress.allowed_hostnames`, and the injection location must be `{"header": true}` in JSON.